Chiamaka, an engineering manager, just made four edits to an email Claude drafted: greeting, word choice, order and sign-off. She wants all of them to stick.

In Claude Cowork her writing profile is saved as /my-voice, a skill she built. One correction prompt can name each rule and supply the edited text as a model:

```
Update /my-voice with what I just changed in that draft: I never open with "Hope you're well," I use "folks" not "team," I lead with the ask before the context, and I sign off with just my first initial on internal mail. Save those as rules in the skill and add this edited draft to the examples so future drafts match it.
```

These four rules are examples that she swaps for her own. The prompt updates both the skill's rules and its examples.